The `api_key:` argument of `Anthropic::BedrockClient.new`, in Anthropic's Ruby SDK, is where an Amazon Bedrock bearer token goes. It sits next to `aws_region:`.

```ruby
require "anthropic"

client = Anthropic::BedrockClient.new(
  api_key: "your-bearer-token",
  aws_region: "us-west-2"
)

message = client.messages.create(
  model: "us.anthropic.claude-opus-4-6-v1",
  max_tokens: 1024,
  messages: [{role: "user", content: "Hello!"}]
)
puts message.content.first.text
```

The final line prints Claude's reply. For models numbered 4.6 or lower, pin an SDK version that predates API version `2026-10-21`, since sending that version to them on Bedrock can return a 400 error.